"Claude for Nonprofits: An Admin's Guide to Data Handling and AI Policy" is an Anthropic webinar that takes the form of a live walkthrough. The material it walks through is a Claude Academy tutorial called "Claude for Nonprofits: Data handling and your AI use policy". At every step, the webinar states whether that step applies to Claude's Team plan, its Enterprise plan or both.